To signal trouble, Ingrid has been prefixing her return strings with "ERROR:". She writes Ruby tools that let an AI assistant check conditions for a ski school, and she suspects there is a proper way to mark a call as failed.

The Ruby SDK for the Model Context Protocol (MCP), the `mcp` gem, has one. A tool returns an error result by building an `MCP::Tool::Response` with a content array and `error: true`:

```ruby
text = "Unable to fetch alerts for CO."
MCP::Tool::Response.new([{ type: "text", text: text }], error: true)
```

The first argument holds a text item carrying the message, and the keyword marks the result as an error. This form is required for failures in any tool that declares an output schema, since such a tool must otherwise return conforming structured content. Error results are exempt from that validation.